A language-tutoring app has a dictionary lookup and a quiz generator available to Claude. In free conversation the model should decide whether to use them, on the quiz screen it must generate a quiz, and during a closing summary it should use neither.

The `tool_choice` parameter of the Claude Messages API controls whether Claude calls a tool. It has four types:

* `auto`, the default, lets Claude determine whether to call a tool.
* `any` forces a call to one of the provided tools.
* `tool` forces a call to the tool you name.
* `none` prevents tool calls.

Free conversation fits `auto`, the quiz screen fits `tool`, and the summary fits `none`:

```json
{
  "tool_choice": { "type": "none" }
}
```

The forcing types depend on the model. Claude Haiku 5.5 accepts them, while Claude Opus 5.6, among others, returns a 400 error for `any` and `tool`. Forcing is also unavailable with manual extended thinking on any model.